Entering the deployment's keys only once leaves a Keycloak realm for self-hosted Claude Managed Agents half configured. The deployment's client needs them through its **Keys** tab, where the import format is **JSON Web Key Set**. The identity provider needs them too, pasted as text with **Use JWKS URL** switched off. That provider has the type **JWT Authorization Grant** and carries the deployment's issuer URL, and the field that receives the pasted key set is **Validating public key**.